# Lifecycle of a federation issuer under Terraform

A federation issuer is an external OIDC identity provider registered with an Anthropic organization. The Anthropic Terraform provider (public beta) manages it through the `anthropic_federation_issuer` resource, in these stages.

**Stage 1: declaration.** The resource block needs `issuer_url` and `name`. The URL has to equal the `iss` claim of the provider's JWTs exactly. The name is a slug (lowercase letters, digits, hyphens) that is unique within the organization, and reusing a name returns 409.

**Stage 2: adoption, for an issuer that already exists.** Terraform takes it over by its ID with the `terraform import` command:

```shell
terraform import anthropic_federation_issuer.example_federation_issuer '<federation_issuer_id>'
```

**Stage 3: protected operation.** The optional boolean `deletion_protection` defaults to `true`. While it is `true`, Terraform refuses to destroy or replace the issuer.

**Stage 4: lifting protection.** Set `deletion_protection` to `false` and apply that change first, before the destroy or replacement:

```terraform
deletion_protection = false
```

**Stage 5: archiving.** Destroying or replacing the issuer archives it. Once the read-only `archived_at` attribute is set, every rule that references the issuer rejects token exchange. The read-only `archived_by_actor_id` records who archived it, as a tagged ID beginning with `user_` or `svac_`.